# Test plan: verifying a Claude Code server-managed settings rollout

Server-managed settings (Claude for Teams or Claude for Enterprise) behave differently depending on whether the machine has a cached copy and whether the session's fetch has confirmed the payload. Use these expected results so that intended behavior isn't filed as a bug. The tests assume that the session is allowed to start and that the client isn't signed in through a Claude apps gateway.

**Test 1: first sign-in, no cache, settings arrive in time and need no security approval.**
Allow, ask and deny rules should be active the moment the session opens. The managed `model` setting isn't used in this session, and the starting mode can differ from `permissions.defaultMode`.

**Test 2: cached `managedMcpServers`, fetch blocked (v2.1.259 or later).**
Claude Code should wait no more than 30 seconds for the fetch before connecting MCP servers. The session then starts without the organization's servers, and `/status` states that. After a later fetch confirms the block, the servers connect.

**Test 3: a cached plugin list that changes the built-in guard.**
Put the change in `prependPlugins`, `appendPlugins` or `enabledPlugins`. Until the fetch confirms the payload, the guard should stay present, in position and on.

**Test 4: a plugin enabled only by the cached list.**
Run this on a machine where an endpoint-managed source, such as an MDM policy or `managed-settings.json`, lists or enables plugins of its own. Before confirmation, the plugin counts as the user's and not the organization's.

**Test 5: a provider missing from the cached `allowedProviders` list.**
Claude Code can hold off refusing, wait for the fresh settings and recheck the provider. With the fetch failing, the expected result is a refused session.